# Four Industries Compared in the comps-analysis Skill

A comparable company analysis benchmarks a business against its peers. The comps-analysis skill in Anthropic's anthropics/financial-services repository tells Claude to modify the spreadsheet by industry, naming metrics to add and metrics to emphasize.

| Industry | Add | Emphasize |
|---|---|---|
| Software/SaaS | ARR, Net Dollar Retention, CAC Payback Period | Rule of 40, FCF margins, gross margins >70% |
| Healthcare | R&D/Revenue, pipeline value, regulatory status | EBITDA margins, growth rates, reimbursement risk |
| Industrials | Backlog, order book trends, geographic mix | ROIC, asset turnover, cyclical adjustments |
| Consumer | Same-store sales, customer acquisition cost, brand value | Revenue growth, gross margins, inventory turns |

ARR is annual recurring revenue, CAC is customer acquisition cost, FCF is free cash flow, ROIC is return on invested capital, and EBITDA is earnings before interest, taxes, depreciation and amortization. The Rule of 40 is a software benchmark combining growth and margin.

Some metrics recur. Gross margin matters for both software and consumer companies, though only software carries the threshold of 70%. Growth is emphasized for healthcare and consumer peers. Customer acquisition cost appears directly for consumer companies and as a payback period for software.

Other parts of the skill are not tied to one industry. Quartile analysis goes beyond mean and median: "premium" companies trade at the 75th percentile, the median shows typical market valuation, and the 25th percentile is "discount" territory. Those markers help show whether a target is trading rich or cheap against its peers. Two sanity checks are also general. Higher growth usually means higher multiples, and larger companies often have better margins thanks to scale benefits.